Seeing two kinds of user identifier in Claude's published login configuration, the developer of a bike-repair booking site began writing a branch for each and searching for a toggle to choose between them.

Only one branch will ever run. For signing in with Claude, currently a Beta Service, the discovery document's `subject_types_supported` field lists both `public` and `pairwise`, but an app always receives a pairwise `sub`. The listing of `public` doesn't change what the booking site gets.

The `sub` value is a claim in the ID token, which identifies the person who signed in and is returned when the `scope` parameter includes `openid`. The developer can remove the code path for `public` subjects and treat every `sub` from Claude as pairwise.